A talent lead at a market maker is drafting next year's hiring plan. The firm is bringing in Claude, and she needs to know whether the existing org chart covers it or whether new jobs will appear.

According to Anthropic's guide "The AI investment firm", firms adopting AI add roles they didn't need before, and it gives examples. One is the embedded AI engineer, who sits with the investment teams and builds agents for the work analysts want to hand off. Another is an owner for the skills Claude follows. The guide also names owners for the evals, the tests of Claude's work.

For her plan, that means considering engineers placed with the investment teams themselves, and naming people responsible for the skills and for the evals.